A supply chain lecturer preparing a class on long-established food producers wanted an example of a family firm that had grown very large and was now working with AI. Cooke fits that brief. Anthropic's August 20, 2026 article on monday.com describes Cooke as a family seafood business founded in 1985 in Blacks Harbour, New Brunswick. It began on one farm site holding 5,000 salmon. According to the article, it has since become the world's largest family-owned seafood company, with operations in 16 countries. The lecturer could set those origins beside the present: Cooke now handles project delivery, resource management, and contract management using Claude together with monday.com, the work management platform. The claim about Cooke's size comes from Anthropic's article, so the lecturer credited it there on the slide.